Ravi runs an investing club and asks a question about a company's whole fiscal year, but each file he has covers a different quarter. He once mistook a half-year total for the annual figure and presented it to the group.

The Claude Cookbook recipe "Using Haiku as a sub-agent" (Python) handles this kind of question by having Claude Haiku 5.5 sub-agents, model calls that extract information from Apple's four fiscal 2023 statements, do the reading, after which Claude Opus 5.5 writes the response. In the sample output, the Claude Haiku 5.5 sub-agent for Q2 FY2023 flagged the scope limits of its own document. It stated that the PDF contained only quarterly and six-month year-to-date data, was not a full-year 10-K, and did not include Q4 FY2023 figures.

A note like that tells Ravi that $211,990 million is the six-month total ended April 1, 2023, and not annual net sales.